On auction night, a collector asks an assistant for the current high bid on a vintage watch. Claude reads the listing page through the Claude API's web fetch tool, but the figure lags behind what the collector sees in a browser. The developer considers adding random text to the URL to force a new copy.

Web fetch, the server-side tool that retrieves page content, has a fetch cache and a supported way around it. Versions `web_fetch_20260309` and later, including `web_fetch_20260318`, accept `use_cache: false`, which bypasses the cache.

Use this option only when the user asks for fresh content or the page changes quickly. A live auction listing qualifies. A background article about the watchmaker's history does not, so requests of that kind should leave the cache in use.